Checking what Claude intends to do, and looking over the changes it makes to files, can both happen without leaving your editor. If you work in VS Code and want to review Claude's plans and edits right there, that capability belongs to the Claude Code extension, which adds a chat panel to VS Code.